Three weeks of trial logs look right, and a furniture maker's IT engineer is ready for his screening server's denials to actually stop requests to Claude. He searches the settings for an "end trial" button and finds none.

His Claude Enterprise organization is in Inference hooks shadow mode, where the AI security server returns verdicts but a deny blocks nothing. The way out is the **Mode** setting under **Failure handling**: switch it from **Shadow mode** back to **Allow the request** or **Block the request**. Under either option a deny blocks the request, so picking **Allow the request** doesn't mean that denials are ignored.

Verdicts take effect again once enforcement is on, which means **Enforce verdicts** must be turned on as well. **Mode** saves as soon as an option is selected, and only the Owner and Primary owner roles can change it.